**Why does the API keep rechecking a geo pin it already accepted? I figured approval was a one-time thing for a Managed Agents agent.**

Approval isn't permanent, because workspaces rely on these checks for compliance and data residency. In Claude Managed Agents (beta), the pin is the `inference_geo` value in an agent's `model` object, and the API compares it with the workspace's `allowed_inference_geos` list at three points: when you set the pin, when you create a session from the agent, and on every turn of that session.

A pin that was allowed on the day you set it gets no exemption later. If the list changes and no longer allows that geo, you can't create new sessions from the agent, and sessions that are already running refuse further turns.